A live trivia game needs host lines quickly, so its developer marked the backup model as fast. Now some requests fail with a 400 error, and others return the first model's refusal with no backup answer.

Both symptoms come from `speed: "fast"` on a fallback entry. In server-side fallback, where the Claude API retries a refused request on another model, that value means fast only: the attempt never drops to standard speed. If the named model has no fast mode, the whole request returns a 400 error. If the developer's fast mode limit on that model is 0 or has been reached, the response is the previous refusal.

Keeping `"fast"` makes sense when a slower answer is worthless to the game. Otherwise the developer leaves `speed` off the entry, and the attempt runs fast where fast mode is available and has room, and at standard speed elsewhere.